The Google Calendar connector links a Google account's calendar to Claude. With it, Claude can answer questions about your meetings, their attendees, and your availability. It also handles changes: Claude can add, change, or delete events for you and respond to invitations. Those changes don't always wait for your approval. In some settings, such as the **Auto** permission mode, Claude can change your calendar without asking you first, so review the approval settings before you start if you want to approve each change yourself.